Wei has already built a small server that connects Claude to her studio's project tracker, following a beginner course. It works, the basics feel familiar, and she is looking for training that goes further.

Claude Academy offers two courses on the Model Context Protocol (MCP), the open standard that connects Claude to external services. The introductory one is Introduction to Model Context Protocol, with 10 lessons and 1 quiz on building servers and clients using the Python SDK. The one Wei wants now is Model Context Protocol: Advanced topics, which has 11 lessons and 1 quiz. Both are linked from academy.claude.com/products/platform. The introduction sits under "Start here", while the advanced course is listed under "Learn more".